**Q: `srt-proxy` without a CA refuses CONNECT, right? And what's the lifeline?**

Right. In `srt-proxy`, the standalone HTTP proxy of Anthropic's Sandbox Runtime, `--ca-fd <fd>` supplies the certificate authority used for TLS termination. The descriptor carries a PEM private key and certificate, and the proxy reads it to EOF. When the flag is missing, every CONNECT is refused.

The lifeline ties the proxy's lifetime to the host that launched it. `--lifeline-fd <fd>` is the read end of a pipe that the host holds, and the proxy shuts down when that pipe ends. Both flags take inherited file descriptors that the host has opened before starting the proxy.